Exceeding a fast mode rate limit on the Claude API produces a 429 error that includes a `retry-after` header, whose value is the number of seconds to wait before retrying. Fast mode covers requests sent with `speed: "fast"`, and its rate limits are separate from the standard ones. Two places show where an organization stands. The Rate limits page of the Claude Console (`platform.claude.com/spending/rate-limits`) displays the limits, and the `anthropic-fast-*` response headers track usage against them.